Readers learn more from the name "Claude" than from a generic phrase like "an AI assistant," so an author disclosing AI help should identify the model or platform. An author who worked with more than one tool should state that as well. This identification is the "which AI tool you used" element, one of five that belong in an AI diligence statement, which is a transparent acknowledgment of how AI took part in the work.